**Will finance see extra charges for the `model_binding_mismatch` entries that appeared once we upgraded ongoing chats to a different Claude model?**

No, those entries are unbilled, and they are expected after a model switch. With preserved thinking on the Claude API, each `thinking` block carries a `signature` recording which model produced it. On replay, the API first runs the model check, which asks whether the current model reads blocks from that producer. A block it cannot read is dropped, not rejected, and reported as `model_binding_mismatch`. That is separate from the prefix check, which verifies that the conversation before the block is unchanged. The request's `model` field is not part of the conversation record, so a switch by itself never fails the prefix check.